**`Switched to <fallback> because <model> is not available`**

`Switched to <fallback> because <model> is not available` is what Claude Code shows when a model is not available to the user's account and Claude Code has moved to a fallback, meaning a substitute model. The message names both the fallback now in use and the model that could not be used. A related message, `The model ... is not available on your <provider> deployment`, names a provider deployment that lacks the model. For that one, the fix is stated in the message itself, so the step is to follow what it says.